Power Digital, the marketing agency behind the Nova platform, relies on Snowflake in two ways described by Anthropic on September 23, 2026. Snowflake lets the agency quickly set up secure data environments for each client. Snowflake Cortex AI then lets it run models like Claude directly on that data, within the existing governance framework.